Billing, status code and schema conformance can surprise a developer when Claude declines a structured outputs request for safety reasons. You pay for the generated tokens, the Claude API returns status 200, and the text might ignore your schema because the refusal message outranks it. This holds on supported models, `claude-sonnet-5-6` among them, since schema constraints don't remove Claude's safety and helpfulness properties. Code can detect the case through `stop_reason: "refusal"`.